A Claude Code deep link does not have to be clicked. The `claude-cli://` URL can also be opened from a shell script, an alias or automation by calling the operating system's URL-opening command and giving it the link as the argument. That call depends on the handler that Claude Code registers on the machine. When it succeeds, a new terminal window appears with Claude Code running and the prompt pre-filled. On macOS, for example:

```bash
open "claude-cli://open?repo=acme/payments&q=review%20open%20PRs"
```